# Troubleshooting a custom Zoom meeting UI on the web

When a custom meeting interface built on the Zoom Meeting SDK for Web misbehaves, the `zoom-meeting-sdk-web` skill in the partner-built Zoom plugin for Claude supplies five common failure points to check. They concern Component View, the SDK's embeddable integration option.

**Is the project on the right SDK?** One common failure is taking the wrong route: building on Video SDK when Meeting SDK Component View was needed.

**Does a backend signature endpoint exist?** Its absence is a listed failure point. The skill's advice for join errors includes checking signature generation.

**How is the password field spelled?** The other check for join errors is `passWord` versus `password`. Component View expects the lowercase form:

```ts
await client.join({
  signature,
  sdkKey,
  meetingNumber,
  userName,
  password,
});
```

**Is the meeting outside the app's account?** Such meetings come with what the skill calls OBF/ZAK requirements, and missing them is another common cause of failure.

**Are higher-end features absent?** Look at the SharedArrayBuffer headers, whose absence is the fifth failure point when such features are expected. HD video, gallery view and virtual backgrounds each require SharedArrayBuffer. For the specific symptom of HD video not working, the skill's fix is to enable those headers.

As an example, a developer whose Component View page throws a join error should inspect how the signature is produced and search the code for `passWord`. A developer whose users see no HD video should turn to the SharedArrayBuffer headers.